**New to this. Is Claude's "context window" the same as everything it learned in training?**

No, those are two separate things. The context window of a Claude model is all the text the model can reference when it generates a response, and the response being written is part of that text. Think of it as working memory.

Training data is the large corpus the language model was trained on. The context window, by contrast, holds what belongs to the request at hand: on the Claude API, that means things like the system prompt, the conversation history, and the output Claude produces for the turn. Newcomers often miss that last item and assume the window covers only what they send.